A clinic's office manager faces dozens of updates each morning and mainly wants to know which ones require him to do something. He asks how a summary would tell those apart from the rest.

Under the digest skill in Anthropic's Enterprise Search plugin, Claude extracts key items from all gathered activity and sorts them into four categories: Action Items, Decisions, Mentions and Updates. The first category answers the manager's question. Action items are:

- direct requests made to the user, such as "Can you...", "Please..." or "@user"
- tasks assigned or due soon
- questions awaiting the user's response
- review requests

A colleague's message beginning "Can you check the rota" would count as a direct request. The skill also says that action items should always be listed first, because they are the most actionable part of a digest.